**Timeline of a Custom UI meeting session on Windows**

The Custom UI example in the Zoom plugin's Meeting SDK (Windows) skill runs through the following stages in order.

**Startup.** `InitSDK` receives an `InitParam` whose `strWebDomain` is `L"https://zoom.us"`, whose `emLanguageID` is `LANGUAGE_English`, and whose `enableLogByDefault` is `true`, together with the `ENABLE_CUSTOMIZED_UI_FLAG` option.

**Authentication and joining.** `AuthSDK` runs with a JWT, and `JoinMeeting` follows.

**Connecting.** The callback `onMeetingStatusChanged` arrives with `MEETING_STATUS_CONNECTING`. At this point the app builds its Win32 window and the Custom UI manager, then creates the video container. The container's bounds come from the window's client area:

```cpp
::GetClientRect(hMyWindow, &rc);
err = pCustomUIMgr->CreateVideoContainer(&pVideoContainer, hMyWindow, rc);
```

The container then gets an event listener through `SetEvent`, is made visible with `Show()`, and is colored dark with `SetBkColor(RGB(30, 30, 30))`.

**In the meeting.** The same callback fires again, this time with `MEETING_STATUS_INMEETING`, and the app now creates its video elements and subscribes to participants. One of those elements is the active speaker view, requested with `pVideoContainer->CreateVideoElement(&pElement, VideoRenderElement_ACTIVE)`. The returned pointer is converted by `dynamic_cast` to `IActiveVideoRenderElement*`, placed with `SetPos`, displayed with `Show()`, and set to auto-track the current speaker with `Start()`.

**Running.** A message loop handles window events and SDK callbacks for as long as the meeting lasts.

**Ended.** Once the meeting is over, the app destroys everything it built.